# Two ways to use the Masjidbox plugin for Claude

The Masjidbox plugin serves two kinds of user, and this guide sets them side by side.

**Someone looking for a mosque.** Suppose a person wants the jumu'ah times of a masjid (mosque) close to where they are staying. The plugin can search near a place, or by name if the person already knows which masjid they want. It then reads the jumu'ah times, and it can equally read the prayer times, the masjid's details, or the donation campaign the masjid is running. Masjidbox's listing states that a time is either supplied by the masjid or, where the masjid publishes no times, worked out using that masjid's method. The answer always states which it is, and the person can check this line to learn whether the masjid published the time.

**Someone building on the Masjidbox API.** A developer writing code against the Masjidbox API has a different need. For this user the plugin offers a search of the API's docs, available from the developer's editor.

**What both users share.** Neither needs an account, and the plugin is read-only. Its two components, Masjidbox and Masjidbox Docs, both connect to mcp.masjidbox.com.